To make sure your `org:admin` access token is the credential that actually goes out, prepare the environment before running Enterprise Frontier Safeguards (EFS, beta) customer-owned storage requests. This applies to the `ant` CLI and to an Anthropic SDK such as the Python or TypeScript one. A leftover API key wins when both credentials are present, so store the token in `ANTHROPIC_AUTH_TOKEN` and clear `ANTHROPIC_API_KEY`.

```bash
export ANTHROPIC_AUTH_TOKEN="<access token with org:admin scope>"
unset ANTHROPIC_API_KEY
```